**How to generate text embeddings on Vertex AI in Python**

Claude can't generate embeddings directly. An embedding is a list of numbers that represents the meaning of a text, and a retrieval-augmented generation (RAG) system built with Claude needs a separate, specialized model to produce it. The Claude Academy course on Claude with Google Cloud's Vertex AI uses `text-embedding-005` for this job, called through the Google GenAI SDK for Python.

**Step 1. Install the SDK.**

```bash
pip install google-genai
```

**Step 2. Import the SDK and create a client.** Replace `YOUR_PROJECT_ID` with your own project ID. The other two arguments are `location="global"` and `vertexai=True`.

```python
from google import genai

client = genai.Client(
    project="YOUR_PROJECT_ID",
    location="global",
    vertexai=True
)
```

**Step 3. Write a function that embeds text.** The method is `client.models.embed_content`. It takes the model name in `model` and the text in `contents`.

```python
def generate_embedding(text):
    response = client.models.embed_content(
        model="text-embedding-005",
        contents=text
    )

    if not response.embeddings:
        return []

    return [e.values for e in response.embeddings]
```

**Step 4. Call it with a text chunk.** When the response holds embeddings, the function collects the `values` of each one, which are the floating-point numbers that represent the semantic meaning of the text. When the response holds no embeddings, the function returns an empty list, `[]`.

Two names are easy to confuse here. The package installs as `google-genai`, while the Python import reads `from google import genai`.